A rate-limit branch that never runs in a Claude API error handler can be the result of ordering. In the Claude TypeScript SDK, a rate-limit error is also an instance of the base class, so a base-class test placed earlier in the chain catches it first. Moving the general test to the end fixes this:

```typescript
if (error instanceof Anthropic.BadRequestError) {
  console.error("Bad request:", error.message);
} else if (error instanceof Anthropic.AuthenticationError) {
  console.error("Invalid API key");
} else if (error instanceof Anthropic.RateLimitError) {
  console.error("Rate limited - retry later");
} else if (error instanceof Anthropic.APIError) {
  console.error(`API error ${error.status}:`, error.message);
}
```

Specific classes go first, and `Anthropic.APIError` goes last.